**A plugin option with nothing left to choose**

Some Claude Code plugin options have only one choice, and that choice is already the default. As of the December 3, 2026 release, version 2.1.336, Claude Code quit presenting Configure options in that case, unless the plugin in question has command hooks. The place where this behavior changed was the `/plugin` command.